Which file, what to remove and what to put in its place: with those three pieces of information, an application can make an edit that Claude has requested. It pulls them from the tool use request, carries out the text replacement in the file and then tells Claude the result. In Claude Platform's text editor tool, this is the `str_replace` command, whose `input` object holds the path, the exactly matching old text and the new text:

```json
{
  "command": "str_replace",
  "path": "primes.py",
  "old_str": "for num in range(2, limit + 1)",
  "new_str": "for num in range(2, limit + 1):"
}
```